**Q: Am I right that nobody at Anthropic checks OSS Scanner reports before they reach maintainers?**

Yes, that is correct. OSS Scanner, Anthropic's free, opt-in service that scans eligible open-source projects with its strongest models, such as Claude Mythos, delivers reports straight from the model. No human reviews them and no human triages them, that is, sorts or assesses them first. Anthropic states both sides of this choice in its Oct 8, 2026 announcement: leaving out human review makes scans faster and more frequent, and it also means a report can be wrong. Each report carries a self-contained reproducer and an explanation of the vulnerability, which give a maintainer material for checking the finding.